The response header `anthropic-organization-id` was introduced by Anthropic on February 10, 2025, across all Claude API responses. Its value is an organization ID, specifically the one associated with the API key used in the request.

```
anthropic-organization-id
```

Because it is a response header, a client reads it from what the API sends back.